The `read:org_audit` scope gives some keys on Claude Platform read access to Safety Cases and Safety Notices. Two conditions apply: the beta Safety Cases API must be available, and the key's organization must have a parent organization. When both are met, the key can read the Safety Cases and Safety Notices of its own organization. It cannot read those records for any other organization.